**Worked example: answering a location question about the Claude API**

A project lead writes to a developer on her team: "We are opening a second office abroad next year. Can the engineers there use the Claude API, and how would we pay for it?" The Claude API is the interface through which the team's software calls Anthropic's Claude models.

A weak reply would be, "Yes, it works everywhere." That overstates what Anthropic says, which is that use of the Claude API is supported in a number of locations.

A better reply separates the two questions:

"On location, Anthropic supports the Claude API in a number of places, and it directs people to its website for updates on where. I will check the website for the new office's location now, and again closer to the opening, in case there has been an update by then. On payment, the Claude Help Center has two relevant articles, 'How do I pay for my Claude API usage?' and 'How will I be billed for Claude API use?' If we need help beyond that, the article 'Where can I go for Claude API support and assistance?' covers where to turn."

The second reply makes no claim about the new office until Anthropic's website has been checked.